For a hotel chain's concierge assistant, a developer is drawing a grid of models against clouds, marking where earlier reasoning is covered. Claude Sonnet 5.6 and Claude Fable 5.1 look nearly universal, and he is tempted to tick every box.

The grid describes preserved thinking, the feature that determines which thinking blocks returned from earlier turns Claude can use. Each of the two models has exactly one blank cell among the listed platforms, and the blanks fall in different columns:

| Model | Platform without a listing |
| --- | --- |
| Claude Sonnet 5.6 | Amazon Bedrock (distinct from bedrock-runtime) |
| Claude Fable 5.1 | Microsoft Foundry (hosted on Azure) |

So an Azure-hosted Foundry deployment lists Claude Sonnet 5.6, and an Amazon Bedrock deployment lists Claude Fable 5.1. The Claude API, Claude Platform on AWS, Amazon Bedrock (bedrock-runtime), both Google Cloud offerings, and Microsoft Foundry (hosted on Anthropic) list both.